**Q: Does Zoom Phone let me script firmware update rules, and can I see which firmwares are updatable?**

Yes to both, through the six operations of the Zoom Phone API's Firmware Update Rules tag. GET `/phone/firmware_update_rules` lists the rules (`ListFirmwareRules`) and POST to the same path adds one (`AddFirmwareRule`). For one rule at `/phone/firmware_update_rules/{ruleId}`, GET returns its information (`GetFirmwareRuleDetail`), PATCH updates it (`UpdateFirmwareRule`) and DELETE removes it (`DeleteFirmwareUpdateRule`).

The sixth operation, GET `/phone/firmwares` (`ListFirmwares`), lists updatable firmwares. This inventory appears in the Phone reference of the partner-built Zoom plugin for Claude in anthropics/knowledge-work-plugins, which advises checking the Zoom API Hub operation page for exact scopes before implementation.